**Q: I'm brand new to this. What would I actually type to Claude to get the Harvest plugin to do something?**

The Harvest plugin's listing in the Claude marketplace offers three example requests, all phrased in everyday language:

- "what did I work on this week"
- "start a timer for the Acme redesign"
- "invoice the tracked time on the rebrand project"

The first asks about recent work, the second starts a timer, and the third asks for an invoice built from tracked time. "Acme redesign" and "rebrand project" are sample project names, so you would use the names of your own Harvest projects in their place.